**`username` and `userName` in the Zoom React Native Video SDK**

`username` and `userName` are two spellings that conflict across Zoom Video SDK material for React Native. According to the troubleshooting notes in the partner-built Zoom plugin for Claude, some samples and docs write `username`, while current typed wrappers often write `userName`. The notes do not declare one spelling correct for every release. Their recommended action is to normalize code to the exact type definitions of the wrapper version that is installed.